**A stopped row that won't open**

Ravi juggles several tasks for a mobile app. In Claude Code's agent view, where sessions appear as rows, he opens one marked as stopped, and it refuses to start. He had forgotten that the same conversation is live elsewhere on his laptop.

When a stopped session's saved conversation is already open in another live Claude Code process on the same machine, Claude Code refuses to start a second process that would write to the same transcript. The message depends on what holds the conversation:

```text
Can't open — this session is running in another terminal
This conversation is already open in another running Claude session — use that one, or close it and try again
```

The first line means a process other than a background session has it. The second means another background session does. Ravi can continue in whichever one holds it, or end that one and try again.